# Code review: configuration that blocks MCP tasks in Claude Code

A team wants its report server's export tool to run as an MCP task, meaning a long job that the MCP server runs itself while Claude keeps working. Members use VS Code, the desktop app and cloud sessions. Their change includes this `settings.json`:

```json
{
  "env": {
    "CLAUDE_CODE_MCP_AUTO_BACKGROUND_MS": "0",
    "CLAUDE_CODE_DISABLE_MCP_TASK_BACKGROUND": "1"
  }
}
```

**Comment 1: remove both variables.** Either value alone can explain why VS Code or the desktop app shows no task row while Claude waits on the call, or why the tool fails. Delete them from `env` and start a new session.

**Comment 2: the desktop registration.** The change lists the server in `claude_desktop_config.json`. A server from that file never gets tasks. Add it to the Claude Code CLI first and call the tool from a terminal session.

**Comment 3: the cloud registration.** The change also relies on `.mcp.json` for cloud sessions. Servers from `.mcp.json` or from a plugin get no tasks there, and a task-only tool returns the server's error. Add the remote server as a claude.ai connector instead. Cloud tasks work with connectors that support them on protocol revision 2026-07-28.

**Comment 4: the test notes.** Anyone testing in VS Code or the desktop app on a Claude Code version before v2.1.331 should update the extension or app and start a new session. If the latest update still carries an older version, a terminal session covers the gap until v2.1.331 or later arrives. The first session after an update can lack MCP tasks, so testers should open another before reporting a failure, and use a terminal session if the call still isn't a task.